**Q: In what order do the blocks go when a user interrupts while I'm holding Claude's `wait` call?**

Stop holding and send one `user` message to the Claude Messages API. It has the `tool_result` that answers `wait`, any late results for your async tool calls, and the user's own text last. If a call stays running, Anthropic recommends ending the wait answer's `content` with a space and then this text:

```text
If a message from the user follows that you have not answered and it needs a tool call, make that call now. Otherwise write your reply in a response with no call, even if you can only say that the work is still running. Do not call wait in that response.
```